Sorting transactions into categories, reconciling accounts, handling bills, and writing reminders about overdue invoices are all tasks a business owner can ask Claude to do. Before any change is saved, the owner looks it over and approves it. This workflow is provided by the QuickBooks in Claude plugin, built by Anthropic in partnership with Intuit.